**Q: I'm filling in a config of Claude models that support structured outputs. Do any IDs end in a date, or are they all short like `claude-opus-4-6`?**

Two of them carry a date. Among the models supported for structured outputs, the Claude Platform feature that makes a response follow your JSON schema, these are listed with dated model IDs:

- `claude-haiku-4-5-20251001`
- `claude-opus-4-5-20251101`

The suffixes differ, so copy them carefully: the Haiku ID ends in `20251001` and the Opus ID ends in `20251101`. Every other supported model is listed without a date. That includes the rest of the Claude 4 entries, which are `claude-opus-4-6`, `claude-opus-4-7`, `claude-opus-4-8` and `claude-sonnet-4-6`.